**Q: Could someone paste a complete curl command for editing a telemetry destination on Claude Platform on AWS? I keep missing pieces.**

Here is the whole pattern, with SigV4 signing, the session token and the workspace header:

```bash
curl https://aws-external-anthropic.$AWS_REGION.api.aws/v1/organizations/telemetry_destinations/$DESTINATION_ID \
    -H 'Content-Type: application/json' \
    -H 'anthropic-version: 2026-10-21' \
    --aws-sigv4 "aws:amz:$AWS_REGION:aws-external-anthropic" \
    --user "$AWS_ACCESS_KEY_ID:$AWS_SECRET_ACCESS_KEY" \
    -H "x-amz-security-token: $AWS_SESSION_TOKEN" \
    -H "anthropic-workspace-id: $ANTHROPIC_AWS_WORKSPACE_ID" \
    -d '{}'
```

`$DESTINATION_ID` is the `tdst_...` ID of the destination, the OTLP/HTTP endpoint that receives your OpenTelemetry spans. The empty `{}` body is only a placeholder, because an update must send at least one field. To stop deliveries, for instance, use `-d '{"state": {"type": "disabled"}}'`; spans produced while the destination is disabled aren't delivered later. If another request changes the destination during your update, you get a 409 `conflict_error`. Read the destination again, then retry.